**What triggers a "bound to a different conversation" 400 when I replay history into a new Claude message thread?**

Look at whether `system` or `tools` changed. Both are create-only in the message threads beta, so changing them means starting a new thread with the full conversation. On a model with preserved thinking, that change makes the conversation's existing `thinking` and `redacted_thinking` blocks invalid, and sending them can return the "bound to a different conversation" 400 error.

Filter those blocks out of the create request. Leave them out of any later replay too, such as one after a `thread_not_found` 404, because your saved history may still contain them. There is a cost: with the blocks removed, the model answers without that earlier reasoning.